If a group of Claude for Government users can no longer sign in and the routing rules that placed people in their organization have stopped matching, both effects are consistent with one event: the organization, their workspace in the tenant, was deactivated while they were still in it. Organization deactivation takes the remaining users with it. Bringing the organization back at a later date does not guarantee that those users come back as well.